Not every unread message calls for an answer, so a Claude Cowork sweep of Slack, Teams and Gmail works best when drafts are limited to the places where the user would really write back and the remainder can be skimmed. The way to get that split is to ask Claude to sort by the action needed, labeling each topic as needing a reply, needing reading, or just FYI.